An invoice importer needs a vendor, a date and a total as separate JSON fields. A paragraph from Claude that mentions all three contains the information but offers no dependable structure for the importer to read. What the job requires is guaranteed-shape output: an object with exactly the specified fields. On the Claude API, tool use provides this, because the tool's schema enforces the shape.